Dmitri manages his company's LLM gateway, and a director asks him why a friend at another firm can talk to Claude in Word while their own staff cannot. The answer lies in where prompts travel. In a third-party environment, such as an LLM gateway, Amazon Bedrock, Google Cloud Vertex AI, or Microsoft Foundry, Claude for M365 does not send prompts directly to Anthropic. Dictation, the feature for speaking a prompt aloud, works by streaming audio to Anthropic's transcription service. Spoken audio is effectively a prompt, so dictation is not offered under third-party authentication. It is available only with direct Claude authentication, in the desktop versions of Excel, PowerPoint, Word, and Outlook. Dmitri can suggest that staff use operating system dictation or their Office application's own dictation feature.